Developers on a fitness-coaching app use `ant`, Anthropic's CLI for the Claude API, every day. One of them keeps a sticky note of commands because she is tired of typing them out from memory. Her teammates use different shells.

The CLI ships completion scripts for bash, zsh, fish and PowerShell. Running `ant @completion` with a shell name generates the script, which is then installed where that shell looks for it.

For bash:

```bash
ant @completion bash > /etc/bash_completion.d/ant
```

For fish:

```bash
ant @completion fish > ~/.config/fish/completions/ant.fish
```

For zsh:

```bash
ant @completion zsh > "${fpath[1]}/_ant"
```

The zsh setup has one more step: restart the shell, or run `autoload -U compinit && compinit`.